**Spreadsheet to slide deck with Claude Cowork: one workflow or two?**

It can be one. Anthropic's April 2026 article on Claude Cowork says that Cowork can carry context across spreadsheets and slide decks in a single workflow. The condition is that Claude Cowork is paired with two other products, Claude for Excel and Claude for PowerPoint. With that pairing in place, the context from spreadsheet work and the context from slide work can travel together through one workflow. Anthropic lists this as an addition to the places where Claude Cowork already operates, which are local files and folders, connected apps like Slack and Google Drive, and the browser.